Prosper Global, a humanitarian organization running more than 200 programs, has two teams that use Claude most heavily, according to Nayid Orozco, who runs its Claude deployment. One is the Community Accountability team. The other is the monitoring, evaluation, and learning team, known as MEL, which Orozco called the cornerstone for measuring the effectiveness and outcomes of the organization's programs.